A product manager on his company's Claude Team plan wants to brainstorm a one-off idea without it shaping later conversations or cluttering his chat list. He also assumes such a chat would vanish entirely when closed.

An incognito chat, opened with the ghost icon in the upper right corner when starting a chat outside a project, meets the first goal. Incognito chats don't contribute to Claude's memory and aren't visible in members' chat histories. His assumption is wrong, though. In Team and Enterprise organizations, incognito chats remain available to owners through organizational data exports. They are also subject to the organization's data retention policies and are retained for at least 30 days for safety purposes. The chat stays out of his history and memory, but an owner's export includes it.